**Q: I've already containerized the shell for Claude's bash tool. Is a list of banned commands a good next layer?**

Validating commands before running them is a good addition to isolation, but build it as an allowlist. A blocklist misses any command you didn't anticipate, while an allowlist names the only executables permitted. For the Claude API bash tool, a Python version might begin with:

```python
ALLOWED_COMMANDS = {"ls", "cat", "echo", "pwd", "grep", "find", "wc", "head", "tail"}
```

Split the command with `shlex.split`, then reject it if the first token isn't in that set. Regard the check as a tripwire for obvious mistakes. An operator glued to a word, as in `cat data.txt|grep x`, stays inside one token and slips past a check for standalone operators, so keep the container.